**Three teammates, three different ways of reaching Claude, and we all need the Verification Portal. How does each of us get in?**

The route into Anthropic's Verification Portal depends on each person's situation:

- **The usual route:** sign in at https://portal.anthropic.com.
- **Anyone who signs in to the Claude Console through AWS or Google Cloud:** open the Console's Grants or Programs page (https://platform.claude.com/settings/grants) and click **Open Verification Portal** instead.
- **A company with no Anthropic organization:** create a free account in the portal and select **Company or organization**.

Whichever route applies, check which organization you're signed in to before linking a cloud account, because you can't move the account to another organization yourself.